The prove-value step is the demo that Claude is told to run on a newly connected tool in the smb-onboard skill of Anthropic's Small Business plugin. According to the skill's gotchas.md file, this step makes the owner trust that the setup is worth completing, and it distinguishes the skill from a form-filling exercise. The file warns that if Claude goes straight from a connection to the interview, the "aha" moment never lands and the owner leaves not knowing what they just enabled.